At a small property management company, the clerk who pays vendor invoices also checks the payables account each month, and her files show only a total with no names or notes. Two best practices in the reconciliation skill of Anthropic's finance plugin apply. On documentation, every reconciliation should include the preparer, the reviewer, the date and a clear explanation of all reconciling items. On segregation, the person who reconciles an account should not be the same person who processes transactions in it. The company would therefore hand the payables reconciliation to someone other than the clerk and add those four details to each file. The skill assists with the workflow and does not give financial advice; review by qualified financial professionals should come before sign-off.